**Q: We already have a Compliance Access Key. I assume that works for pulling local Claude Code and Cowork sessions too, and we don't need a new credential?**

Correct. For Cowork and Claude Code sessions that run on users' machines, Anthropic's Compliance API works with your organization's existing Compliance Access Key. With that key you can do three things: list sessions across the organization, fetch the metadata of one session, or pull a session's transcript. This support for sessions on users' machines was announced on August 11, 2026, in beta for Enterprise organizations, and Anthropic notes that it comes with some exceptions.